The `anthropic_beta_claude_tag_slack_channel` resource in the Anthropic Terraform provider, which is public beta software, represents a Slack channel set up for Claude Tag. It supports import through the `terraform import` command:

```shell
terraform import anthropic_beta_claude_tag_slack_channel.example_beta_claude_tag_slack_channel '<id>'
```

In this command, `example_beta_claude_tag_slack_channel` is the name given to the example resource, and `<id>` is a placeholder. Importing a channel and then running a plan shows which settings the channel already stores.